The security team at Daisuke's robotics startup has just updated its firewall rules, and he wants to know whether Claude Code can now reach the company's self-managed GitHub server. His plan was to ask a developer to launch a session and report back.

Claude's organization settings offer a direct check for a GitHub Enterprise Server (GHES) connection, the link an Owner sets up once on a Team or Enterprise plan. Daisuke goes to **Organization settings > Git providers** at https://claude.ai/admin-settings/source-control#github-enterprise, opens the **More options** menu on the connection, and selects **Test connection**. The result may mention a second test, which connects the way Anthropic-hosted cloud sessions do. If that test failed and the instance is behind a firewall, he should allow all of Anthropic's outbound IP addresses; if it could not run, he should retry in a few minutes.